Amina's project dashboard shows a row for every item attached to an agent session. When several removals run at once, the replies arrive out of order, and she cannot tell which row to clear.

Each reply names its own item. The Claude API's beta Delete Session Resource endpoint for Managed Agents answers with a `BetaManagedAgentsDeleteSessionResource` object, and that object's `session_resource_id` field is a string holding the ID of the session resource that was deleted. An example value is `sesrsc_011CZkZBJq5dWxk9fVLNcPht`.

So after each `DELETE /v1/sessions/{session_id}/resources/{resource_id}` call, Amina reads `session_resource_id` from the response, looks up the row stored under that ID and removes it from the dashboard. The object also has an `id` field with the same value, but `id` is deprecated, so `session_resource_id` is the field her code should use.